**I figured I'd just start pasting my lab work into Claude and sort out the rules as I go. Is there any reason to plan first?**

Claude Academy's course AI Fluency for Scientists (beta) recommends the opposite order. Before you give an AI your work, develop a plan for how you will collaborate with it, and decide what data you feel comfortable sharing with it. The course puts this groundwork in its opening part, ahead of giving the AI any context about your research. By the end of that part, learners understand different approaches for collaborating with AI and have their own rules for what they want to share.